**Q: I remember the Macrobond Assist listing on the Claude marketplace having a tagline about never needing to do analysis again. Have I got that right, and what else does it claim?**

No, the tagline leaves the analysis with you. The Macrobond Assist listing in the Claude marketplace reads: "Spend your time on the analysis, not on finding the data". The work it proposes to reduce is the search for data.

The listing also describes the product in three short statements: "Private by design.", "Grounded in trusted macro intelligence." and "Ready for institutional AI deployments." These are the listing's own descriptions of Macrobond Assist, which it presents as connecting Claude to 290M+ licensed macroeconomic time series.